For compaction and preserved thinking, Claude Platform on AWS offers seven models in beta through the Messages API: Claude Fable 5.2, Claude Fable 5.1, Claude Opus 5.6, Claude Opus 5.5, Claude Sonnet 5.6, Claude Sonnet 5.5 and Claude Haiku 5.5. The feature concerns thinking blocks that remain valid in turns kept after the API writes a compaction summary. Neither Claude Mythos 5.2 nor Claude Mythos 5.1 appears among the supported models on this platform.